**Instead of using the Verification Portal, can I just tell our Anthropic account team that our org has no PHI? We have a BAA and Legacy ZDR and want EFS.**

Don't do it through either channel. A company with both a Business Associate Agreement (BAA) with Anthropic and Legacy Zero Data Retention (ZDR) should not confirm that its current organization is free of protected health information (PHI), whether in the Verification Portal or by way of its account team.

For that combination, use Enterprise Frontier Safeguards (EFS) in a new organization. On Claude Platform, accepting the terms grants EFS only to organizations that don't process PHI, BAA or not. Offering EFS to your customers is in beta and needs Anthropic's approval.